Visitors at a museum kiosk type questions about exhibits. Its developer lists two backup models for declined questions and wants the first to be as quick as circumstances allow and the second to be predictable.

Server-side fallback in the Claude API, which retries a refused request on another model, handles both through the `speed` field on each fallback entry. The kiosk's requests set `speed: "fast"` to use fast mode.

- **First backup:** leave `speed` off the entry. The attempt runs fast where fast mode is available on that model and has room, and at standard speed otherwise.
- **Second backup:** set `"speed": "standard"`. The attempt always runs at standard speed.

In Python, with `first` and `second` holding model IDs, the entries look like this:

```python
{"model": first}
{"model": second, "speed": "standard"}
```